Four levels against five is the maximum depth that separates Zoom's two SDK object trees: 4 for the Meeting SDK and 5 for the Video SDK. They also differ in how video is subscribed, with per-user renderers in the Meeting SDK and a per-user Canvas (SDK-rendered) or Pipe (raw frames) in the Video SDK. Subscribing to a share is listed identically for the two, as going through the `IZoomVideoSDKShareAction` that a callback supplies. These points come from the Zoom plugin's singleton hierarchy guide for the Video SDK on Windows.